**Not using Fable at all: our stack mixes Opus, Sonnet and Haiku. Where does that leave us if we want to give customers EFS?**

It rules out two platforms. For Enterprise Frontier Safeguards (EFS) on customer traffic, in beta on the Messages API, Amazon Bedrock (bedrock-runtime) and Claude Models on Google Cloud (Google managed) list no Opus, Sonnet or Haiku model. Three platforms remain. The Claude API and Claude Models on Google Cloud (Anthropic managed) name particular versions from those families, such as Claude Opus 5.6, Claude Sonnet 4.6 and Claude Haiku 5.5, so match your exact versions against that 16-model list. Claude Platform on AWS gives its coverage as "All models".